A reviewer at a crossword-setting app flags what looks like a duplicate: the same delete statement appears twice in a colleague's notes for checking database copies. The app uses self-hosted Claude Managed Agents on Kubernetes, and both lines should stay.

A backup test loads the dump into a second database named `<database>_restored`. This statement removes it:

```sql
DROP DATABASE <database>_restored;
```

The first use is the retry path. If the load reports an error, fix its cause, drop the database, create it again with `CREATE DATABASE <database>_restored OWNER <role>;`, and repeat the load. The second use is the final cleanup, which the database administrator runs when the test is finished. A test that succeeds on the first try needs the statement only once, at the end.